Creating a team activity and then reading its results need not mean moving between tools, according to the Claude marketplace listing for one plugin. The activities it names are polls, surveys, recurring standups, live Q&A and team check-ins, along with other interactive experiences, and the results of each can be retrieved and analyzed in the same place. This claim belongs to the listing for Polly, a team engagement plugin for Claude.